**Q: I pulled our organization's data export and can't find Agent Proxy keys or network events. We used the proxy before moving to CMEK. Did the export fail?**

Not necessarily. Your organization's data export can omit Agent Proxy key details and network events. That includes your situation: an organization that used Claude Code's self-hosted Agent Proxy earlier and now uses customer-managed encryption keys (CMEK).

Network events are records that Anthropic can keep, on a best-effort basis, for requests through the proxy from sessions in Claude Tag and the sessions and Claude Tag routines they start. Because the export can leave them out, their absence from it doesn't show that none were kept.